**`--permission-prompts none`**

`--permission-prompts none` is a flag that Claude Code 2.1.259 (September 2, 2026) added for unattended headless hosts:

```
--permission-prompts none
```

With it, anything that would have raised a permission prompt was denied automatically. The flag did not replace the active permission mode, which kept deciding, and that included auto mode.